Someone who wants to handle social media work without leaving Claude Code has four kinds of task covered by one plugin: scheduling posts, managing the integrations that link social accounts, uploading media and tracking analytics. These tasks extend across 28+ platforms. The plugin that does this is Postiz, which appears in the claude.com plugin marketplace with Nevo David credited as its maker.